**Q: Just checking: after my device is paired with Claude for macOS, I can close the Hardware Buddy window and it'll keep reconnecting on its own?**

Yes. Once a device has been paired, the Hardware Buddy BLE bridge, the Bluetooth Low Energy link in Claude for macOS and Windows, reconnects automatically in the background. The Hardware Buddy window only needs to be open for three things: the initial pairing, the stats panel (which the desktop fills from the device's status replies), and the folder drop target (where a dropped folder is streamed to the device). You can reach the window again through **Developer → Open Hardware Buddy…** whenever you want one of those.